A reader of the paging log in Anthropic's On-Call Kit can get from any page or no-page decision to three things connected with it: the alert, the thread and the incident record. Pointers to all three are kept together on the closing line of the entry. The entry format in `templates/paging-log.md`, part of the anthropics/oncall-kit repository, names that line the Links field.